**Q: I've estimated for years and we have several prices on file for the same stock. Which does the Claude for Manufacturing plugin's quote-build skill use?**

A: It cites the material price to one of three sources, in order of preference. First is an actual purchase price with its PO (purchase order) number and date, the best basis available and the only one that reflects what the plant actually pays. Second is a current supplier quote, with its validity period. Third is standard cost, labelled "standard cost (3rd preference, no actual-cost comparable)". That label comes with the reminder that standard cost does not say whether the last job of this kind made money.